**Models and request features in the Anthropic CLI, July to October 2026**

The Anthropic CLI (`ant`) follows the Claude API closely, and its releases show when each model and request feature became part of the tool. Four models joined between late July and early October 2026. Version 1.21.0 brought `claude-opus-5` on 2026-07-24. After it came `claude-opus-5-5` in 1.35.0 (2026-09-22), `claude-sonnet-5-5` in 1.36.0 (2026-09-28) and `claude-haiku-5-5` in 1.39.0 (2026-10-07). The last of these releases also changed `/v1/models`, which gained lifecycle stage fields and a filter on lifecycle stage.

Request and response features grew over the same months. Two sets arrived with a beta label. Version 1.33.0 (2026-09-15) added the `compaction` parameter together with signed compaction blocks, as a beta. Version 1.35.0 added support for inline tool definitions and for MCP (Model Context Protocol) tool-list pinning, in an entry marked beta.

Version 1.36.0 moved a feature in the other direction, out of beta. It recorded cache diagnostics as generally available, exposed as `diagnostics` on two types: MessageCreateParams, which describes a request, and Message, which describes the result. The same release added a thinking type named `between_tools`.

Version 1.42.0, released on 2026-10-15, added another request and response pair to Messages. On the request side it introduced the `speed` parameter. On the response side it introduced the `usage.speed` field, which sits inside the `usage` object. A script that sends `speed` or reads `usage.speed` through `ant` therefore has 1.42.0 as its minimum version.